**Annotated listing: a Python client for the Claude API with an empty constructor**

The program below runs in a pod on a self-managed Kubernetes cluster and uses the Anthropic Python SDK. It authenticates through Workload Identity Federation (WIF), which exchanges a cluster-signed JSON Web Token (JWT) for an Anthropic access token.

```python
import anthropic

client = anthropic.Anthropic()  # (1)

message = client.messages.create(  # (2)
    model="claude-opus-5-6",
    max_tokens=1024,
    messages=[{"role": "user", "content": "Hello, Claude"}],
)
print(next(block.text for block in message.content if block.type == "text"))  # (3)
```

**(1)** The constructor receives no arguments because the pod spec supplies the configuration as environment variables. `ANTHROPIC_IDENTITY_TOKEN_FILE` holds the path where Kubernetes mounts the projected service account token, for example `/var/run/secrets/anthropic.com/token`. Four more variables accompany it: `ANTHROPIC_FEDERATION_RULE_ID`, `ANTHROPIC_ORGANIZATION_ID`, `ANTHROPIC_SERVICE_ACCOUNT_ID`, and `ANTHROPIC_WORKSPACE_ID`. The last one is required when the federation rule covers multiple workspaces.

**(2)** No credential handling appears around the request. Each time the SDK performs an exchange, it goes back to the file on disk for the JWT. That behavior fits the `serviceAccountToken` projection, which rotates the file's contents before `expirationSeconds` elapses. Renewing the Anthropic access token is also automatic once the variables are set.

**(3)** The final line prints the text of the first content block whose `type` is `"text"`.

The exchange itself has a recognizable outcome. When it works, the result contains an `access_token` with the prefix `sk-ant-oat01-` and an `expires_in` value counted in seconds. A rejected exchange can instead produce an opaque `401` response of type `authentication_error`, whose message reads `Authentication failed`.